`CLAUDE_SECURITY_SCAN_TIP` controls the scan suggestion in the Claude Security plugin for Claude Code. The plugin can suggest running a security scan after a push, and setting the variable to `off` stops that suggestion:

```
CLAUDE_SECURITY_SCAN_TIP=off
```

This setting governs the suggestion itself. Turning off the plugin's telemetry is done separately, through Claude Code settings such as `DISABLE_TELEMETRY=1`.